`ANTHROPIC_BASE_URL` and `ANTHROPIC_API_KEY` tell the `ant` CLI which server to call and which key to send. For self-hosted Claude Managed Agents running on Docker Compose, export both from the directory that holds the stack's `.env` file:

```bash
export ANTHROPIC_BASE_URL=http://127.0.0.1:8400
export ANTHROPIC_API_KEY=$(grep '^CMA_SERVER__API_KEY=' .env | cut -d= -f2)
```

Despite its name, `ANTHROPIC_API_KEY` here carries the server API key, which `.env` stores as `CMA_SERVER__API_KEY`. Do not put your Claude API key in it.